Choosing where Claude's inference runs and where a workspace's data is stored relies on a feature whose status is stable, and which can be used under zero data retention (ZDR) because it is ZDR-eligible. That eligibility comes with one qualification, namely that Covered Models are subject to restrictions. The feature is data residency on Claude Platform, made up of the inference geo and workspace geo settings.